`openssl verify` is the gate at the start of switching a Claude Enterprise MCP tunnel to a certificate authority (CA) that setup added. It confirms that the stored CA signed the stored server certificate. Go on only if it prints `OK`, and with any other result revoke nothing. The check uses OpenSSL 3 and applies to research preview tunnels only on release 3.0.0 or later. On Docker Compose it looks like this:

```bash
sudo openssl verify -no-CApath -no-CAstore -CAfile data/ca.crt data/tls.crt
```